**Auditing a framework that builds the messages for you**

When a third-party agent framework assembles requests to Claude Fable 5.1, it may alter past turns without the developer knowing, and such edits make thinking blocks fail the Claude API's prefix check. One audit is to record the exact requests across several ordinary turns and verify that each matches its predecessor except for the newly appended turns. Another audit uses the API itself: send the beta header `thinking-binding-controls-2026-08-01`, set `thinking.block_binding.prefix_mismatch_behavior` to `"drop_block"` so that invalid blocks are dropped, run a session, and log `input_transformations`.